Having seen only Python examples, a developer at a solar installer isn't sure where the team setting belongs. His company's agent, which sorts site-survey reports, isn't created in application code at all. It lives in an agent file that is applied with `ant apply`.

For Claude Managed Agents (beta), the `multiagent` setting is the same block wherever the agent is defined. In an `ant apply` agent file it goes in the YAML frontmatter. To enable dynamic workflows, which let the agent start a run that spreads many reports across parallel agents, he writes:

```yaml
multiagent:
  type: multiagent_20261001
  workflows:
    type: enabled
```

Workflows default to enabled on the `multiagent_20261001` type, but spelling it out is the recommended form. The agent's system prompt still needs a line saying when to start a run, for example when more than a few reports arrive.